Someone watching an agent work may get few updates even though the agent is busy: tool call follows tool call, and little readable text comes between them. The turn might even open with an action and no announcement of the plan. Both are behaviors of Claude Fable 5.2 during long turns. They can surface after switching to the model with the application code untouched, which makes user-facing updates one of the items to review in existing prompts.